A competitor analysis tool asks Claude to compare a dozen companies using current web information. Some long reports end unfinished, and the developer has been appending a "please keep going" message by hand.

The Claude Messages API can pause a long-running turn that uses the web search tool, and it signals this with `stop_reason: "pause_turn"`. The turn continues when a new request sends the paused assistant message back without changes. With the Anthropic Python SDK:

```python
client = anthropic.Anthropic()
tools = [{"type": "web_search_20250305", "name": "web_search"}]
messages = [{"role": "user", "content": "Compare these twelve companies: ..."}]

while True:
    response = client.messages.create(
        model="claude-opus-5-6", max_tokens=4096, messages=messages, tools=tools
    )
    if response.stop_reason != "pause_turn":
        break
    messages.append({"role": "assistant", "content": response.content})
```

This pattern is for requests without Resumable Messages. Requests that enable that beta feature continue a paused turn with its resumption token.